A nonprofit's grants writer drafts a funding proposal in a private chat with an AI tool, then posts the finished file for her director to review. The director dislikes the emphasis but cannot tell which instruction caused it.

Arnab Bose, Chief Product Officer at Asana, described this gap in Anthropic's September 29, 2026 article on how Asana builds human-agent teams with Claude. A highly AI-fluent person could probably get great responses from a one-on-one agent, he said, but afterward the reviewers "don't know what the prompt was and what the back-and-forth was." If they disagree with the guidance given, they cannot get aligned on it.

The alternative at Asana is to give the work to an agent on a shared task. The request, the pushback and the output then sit in one place, and reviewers can revise the instructions that produced the output.